**Q: Are the timestamps on a Claude Enterprise RBAC group Unix epoch seconds? My parser expects integers.**

They aren't integers. In the Claude API's `RBACGroup` object, which the RBAC Groups API returns for Claude Enterprise organizations, both `created_at` and `updated_at` are strings in RFC 3339 date-time format. `created_at` records when the RBAC Group was created, and `updated_at` records when it was last updated. A response to `POST /v1/organizations/rbac_groups` can contain values like these:

```json
{
  "created_at": "2024-10-30T23:58:27.427722Z",
  "updated_at": "2024-10-30T23:58:27.427722Z"
}
```

Switch your parser to one that reads RFC 3339 strings, and note that the example value includes fractional seconds.